**Typefully: drafting and cross-posting with Claude**

Typefully, a social media scheduler listed on Claude's marketplace, supports two kinds of drafting request once it is connected. A user can ask Claude to draft tweets, threads, and posts and then cross-post them on each platform. A user can also ask Claude to turn existing material into drafts, and the listing names four inputs for this: ideas, docs, voice notes, and meeting transcripts.